**Clearing an outdated saved host key after a changed-key warning**

While you investigate a host key refused by Claude Desktop, `ssh` in a terminal may warn that the machine's key has changed. Removing the old saved entry is correct only when the fingerprint in the warning equals the machine's own. A mismatch, or no means of checking, means staying disconnected. With a confirmed match, delete the old line in a text editor and rerun `ssh`. The file and line number come from the warning's text, in the form `Offending <type> key in <file>:<line>`.